Three dispatchers at a transit office take turns at one Windows desktop, all logging in to it with the same computer account. One of them, Rosa, is getting her own laptop and wants to take her Claude work along.

Claude Desktop connected to Claude for Government can export its data to a zip file that you import on another computer, provided your organization allows the move and **Settings > Import & export** shows an **Export…** button. Rosa should know what the file covers. It holds the Claude Desktop data of the Windows, macOS, or Linux account that is logged in, and only what is stored on the computer doing the export. People who log in with the same computer account share one history, so Rosa's zip file holds her coworkers' data too. Anything she did on a different computer isn't in it.